Reservations at a brewery taproom go through a site whose security header lists where forms may send the visitor, and the list holds only the site itself. The developer has just added a login control that posts a form to the site's own back end, so the list looks complete.

One host is missing. The control is a Claude button, part of Claude Platform OAuth, which is a prerelease Beta Service whose endpoints and behavior can change. The form's action is the app's own route, but that route redirects to `https://auth.claude.com`. When a page's Content Security Policy has a `form-action` directive and the Claude button submits a form, that host has to be added to the directive:

```
form-action 'self' https://auth.claude.com
```

This addition applies only to policies that contain `form-action`. The button's logo needs no Anthropic host, because the element holds the logo itself.